**We run long conversations against the Claude API from a Go service, and a colleague mentioned something called compaction. What exactly do I have to switch on to get it?**

Compaction is a beta context-management feature whose response can include a compaction block holding a summary. In the Anthropic Go SDK it takes two settings on `anthropic.BetaMessageNewParams`. List the beta `compact-2026-01-12` in `Betas`, and add the compaction edit to `ContextManagement.Edits`:

```go
Betas: []anthropic.AnthropicBeta{"compact-2026-01-12"},
ContextManagement: anthropic.BetaContextManagementConfigParam{
    Edits: []anthropic.BetaContextManagementConfigEditUnionParam{
        {OfCompact20260112: &anthropic.BetaCompact20260112EditParam{}},
    },
},
```

The edit is the `OfCompact20260112` variant of the union, and it takes a pointer to `BetaCompact20260112EditParam`, shown here as an empty struct. Send the params with `client.Beta.Messages.New`.